To find out when a Claude Managed Agents deployment last ran on its cron schedule, read the actual start time that the beta deployments API keeps on the deployment object. The timestamp counts scheduled runs only, so starting a run manually does not change it. It survives archiving, which means an archived deployment still shows its last scheduled start. Before any scheduled run has completed, the value is null. The field is `last_run_at`, inside `schedule`.